The MyBills AI plugin for Claude checks an Indian household bill in a short sequence of steps. First, the user either types the bill type or the company, for example Electricity, Water, Gas or Airtel Postpaid, or attaches a photo or PDF of the bill. Next, the user picks their company from a numbered list. The last step is to send the number that appears on the bill.